**Q: I'm about to impose a tight response template on our Claude API incident-triage agent to save seconds. What should I watch for in testing?**

Two risks come with shortening visible output. The first concerns content: an output shape can cut material the task needs, so a template with no slot for a caveat or a second suspected cause may lose it. The second is specific to agents: shorter replies change what happens next in the loop, so the effect isn't confined to the one reply you trimmed.

Because of that, timing a single request won't settle it. Run the whole eval with and without the template in the same run, and compare quality along with the time per completed task.